Priya, a release engineer, runs Claude Code in a script with no person at the keyboard, and she has built her own approval tool to answer its permission questions. One morning the job stops with this:

```text
Error: MCP tool mcp__permissions__approve (passed via --permission-prompt-tool) not found. Available MCP tools: none
```

Claude Code prints this error, with the name of whichever tool was passed, when the tool given to `--permission-prompt-tool` wasn't among the connected Model Context Protocol (MCP) tools at the moment the run first needed a permission decision. Two causes are possible: the tool's server never connected, or no connected server exposes a tool by that name. The list after `Available MCP tools:` names the MCP tools that were connected. Priya reads that list first. Hers says `none`, so no MCP tools were connected when the decision came up.